Quiz questions for a pub-trivia service come from `claude-haiku-4-5`, with a stronger model suggesting how to balance each round. The editor would like those suggestions displayed next to the finished quiz.

That is possible with the Claude API advisor tool (beta, `betas=["advisor-tool-2026-03-01"]`) when the advisor, the model named in the tool definition, returns plaintext. Claude Opus 4.8 does, and `claude-opus-4-8` is a valid advisor for `claude-haiku-4-5`. The `advisor_tool_result` block then holds `content` of type `advisor_result`, with two fields: `text` and `stop_reason`. In Python:

```python
for block in response.content:
    if block.type == "advisor_tool_result" and block.content.type == "advisor_result":
        print(block.content.text, block.content.stop_reason)
```

Keep the type check, because encrypting advisors such as Claude Opus 5.6 and failed consultations use other shapes. A `stop_reason` of `"max_tokens"` means the advice hit the tool's optional `max_tokens` cap.